**Reviewer flagged the password in our system prompt, but isn't that text sealed?**

Our customer holds their Enterprise Frontier Safeguards (EFS) bucket and also sends requests through our platform. I argued that our prompt is stored encrypted, so the password is hidden.

The reviewer is right. Your prompts and instructions do sit in the customer's bucket as Sealed Safety Data, the encrypted form that their team can't read. That encryption doesn't fully hide what you add, though. A customer who both holds the bucket and sends requests might infer your system prompt, tool definitions, and tool results, and this can happen even when no Safety Case exists. Remove the password and keep secrets out of all three places. If the prompts must be kept from this customer, hold the bucket yourself.